Years of hive-inspection notes sit in a beekeeping app whose Claude summaries were written in C# against the community-built tryAGI client. Its one maintainer has no time this season to rework that code. He wants to stay on the client he already knows, yet his project still refers to it as `Anthropic`.

That name has changed hands. As of version 10, the NuGet package `Anthropic` is the official Anthropic SDK for C#, and only its versions 3.X and below were the tryAGI SDK. The community client moved to a package of its own, `tryAGI.Anthropic`.

To continue with the former client, the maintainer edits the project's package reference so that it reads `tryAGI.Anthropic` in place of `Anthropic`. If he later chooses the official SDK, `dotnet add package Anthropic` at version 10 or later is the package to use.